**Q: A migration rulebook is basically a big lookup table mapping old-language types to new-language types, right?**

Only for one kind of migration. In Anthropic's code migration process for Claude Code (July 16, 2026), the rulebook's shape depends on architectural decisions made at the start, chiefly whether the new code follows the same structure as the old or is completely redesigned.

When the structure is preserved, as in Jarred Sumner's Zig-to-Rust port of Bun, the rulebook is primarily lookup tables that translate types and idioms between languages. It points to the gap inventory, the list of places needing refactoring, for the harder-to-translate components. When the code is redesigned, as in Mike Krieger's Python-to-TypeScript port, the rulebook is a design document.